**How a Rust client sees that a Managed Agents tool call is waiting**

Some tool calls in a Claude Managed Agents (beta) session do not proceed until the client sends a `user_tool_confirmation`. Answering them is a real decision, made by a human reviewer or by your own rule. An unattended run should answer with a denial, and blanket approval of paused calls is never right. The sign of a waiting call is `Ask`, one of three values (`Allow` and `Deny` are the others) of `BetaManagedAgentsAgentEvaluatedPermission`. It appears in the optional `evaluated_permission` field of `AgentToolUse`, `AgentMcpToolUse` and `AgentCustomToolUse`.

```rust
// Permission = BetaManagedAgentsAgentEvaluatedPermission
// Event = BetaManagedAgentsStreamSessionEvents
Event::AgentToolUse(call) if call.evaluated_permission == Some(Permission::Ask) => {
    // decide, then send user_tool_confirmation for call.id
}
```